**Keeping credential logic out of a Unity client**

Direct credential logic should be avoided in the Unity client, according to the design guidance for Zoom Video SDK Unity apps in the Zoom Plugin, a partner-built Claude plugin. Its architecture places JWT signing on a server. The Session Manager Script, the central script that the Unity scene calls into, reaches that signer through an intermediate step: it calls the Token API, which depends on the Server JWT Signer.